**What `thread.update(...)` does and doesn't do**

`thread.update(...)` stores new field values in the Claude SDK's message thread helper (beta, header `message-threads-2026-08-12`) without contacting the API. The new values stay in force on every turn that follows.

```text
C#:    thread.Update(p => p with { ... })
Java:  thread.update(b -> ...)
PHP:   $thread->update([...])
Go:    thread.Params.MaxTokens = ...
```

Its reach narrows after the thread's first response. From then on, `system`, `tools` and the fixed fields, whose values must match those stored with the thread, can't be changed through it.